Before approving Claude's help with outages in Slack, Greg, a finance partner for the engineering department at a travel booking company, asks two questions: how is the work charged, and can a bad month of incidents be kept within a number he has planned for?

The feature under review is Claude Tag on-call, which puts Claude on call with a team for incident response in Slack and is available on the Team and Enterprise plans. On-call work is billed to the organization as usage. The organization can cap it with a monthly spend limit, which answers Greg's second question.

Outside setup, changing the monthly spend limit is an Owner's task. A Claude Tag admin on the Enterprise plan can edit the on-call's Access bundle (its connections, repositories, and skills) and set per-channel access, but Greg takes his number to an Owner.